Camille's survey connector builds a CSV export for Claude. To be helpful, she also pasted the file's link into the tool's text reply. Now Claude Code shows an error where the tool's result should be.

When an error replaces an MCP tool's result in a Claude file transfer (the experimental extension `io.modelcontextprotocol/files`), there are three things to look for. The first is a copy of the download URL outside its target, the part of the result that tells Claude where to fetch the file. Camille's pasted link is such a copy, so she removes it. The second is a header name listed twice. The third is a response over its limit: a response that returns a file must stay under 1,000,000 bytes with room to spare, and the bytes at the target don't count.